**Once my rules and the read/edit auto-approvals don't apply, everything hits the classifier in Claude Code auto mode. Correct?**

Most actions do, but not all. The classifier is the model that reviews actions instead of you, and several paths go around it:

- If a `PreToolUse` hook returns `"allow"`, the action can skip classifier review.
- A mod you install can also approve an action, although there are cases where its approval doesn't override your rules and hooks.
- Some tool calls that a mod makes don't go to the classifier.
- By default, some critical-path removals don't go to the classifier either.

If an action ran without review, your hooks and installed mods are worth checking.